Connector name normalization in the Claude Enterprise Analytics API gives a connector one consistent name across sources. On the connector usage endpoint, which breaks down connector adoption for a Claude Enterprise organization, differently written labels are reported under the same value. `Atlassian MCP server`, `mcp-atlassian`, and `atlassian_MCP`, for example, all appear as `atlassian`.